On a theater's box office team, the sole programmer has a mixed pile of material for an agent: the seat-map service's source code, a refactoring idea that colleagues must approve, and a folder of sales spreadsheets that was never under version control.

Self-hosted Claude Managed Agents offers two routes, and the material decides between them. A Git repository fits when the agent should review code or answer questions about it, and when its changes should end up on a branch for the team to review. The seat-map code and the refactoring both qualify: the session starts with the repository cloned in its sandbox, and the agent can push to a branch that the settings file allows.

The spreadsheets aren't in a repository, so for those the programmer moves data in and out of the session instead.